"What safety testing was done on this model?" a product lead asks, days before a warehouse company launches an assistant that answers shift supervisors' questions about stock. The developer built it on Claude Opus 5 (model ID `claude-opus-5` on the Claude API), and all he has to show is a spreadsheet of his own trial prompts.

The document he needs is the Claude Opus 5 system card, which records the safety evaluations and deployment decisions for that model. It is hosted on Anthropic's main website:

https://www.anthropic.com/claude-opus-5-system-card

His spreadsheet shows how the assistant handled warehouse questions, while the system card covers how the model itself was evaluated for safety and what was decided about deploying it. He can send the product lead that link. This card is about Claude Opus 5, which is a legacy model; Claude Opus 5.6 is the current Opus model.